**Why does `axt-verify run` want a `--state` file at all? Isn't each run independent?**

No, every run builds on the one before. `axt-verify run` checks the Access Transparency transparency log (in beta) in this order:

1. It fetches the latest checkpoint, the log's signed summary, and verifies its signature and origin line.
2. It proves the log only appended entries since the checkpoint saved last time.
3. It pages through Access Transparency events on your Activity Feed.
4. It rebuilds each event's leaves (its form in the log) and verifies an inclusion proof against them.
5. It compares events it verified earlier with what it recorded then.

Last, it writes the new checkpoint and its progress to the `--state` file, which is the next run's starting point.